Tomás is the primary release manager for a Model Context Protocol (MCP) release. The hard freeze has passed, a contributor has found a serious problem, and Tomás is being pressed to let the fix in on his own authority. He cannot do that. In the MCP release process, any change after hard freeze is approved by the Core Maintainers, the project-wide technical leadership. They are also the ones who accept or reject SEPs (Specification Enhancement Proposals), while Tomás coordinates when reviews are scheduled.

More generally, a release manager who is blocked can escalate the decision to the Core Maintainers. Their obligations run the other way too: they make sure release managers have the access and resources the job needs, and they invite release managers to Core Maintainer meetings.